# Timeline: a one-skill plugin through Phases 4 to 6 of `/plugin-dev:create-plugin`

The `/plugin-dev:create-plugin` command, from the plugin-dev plugin for Claude Code, moves through eight phases. This timeline follows the three that create and check files, for a plugin with a single skill.

**Phase 4, start.** Claude determines a descriptive name in kebab-case. The location is the user's choice: Claude asks "Where should I create the plugin?" and suggests the current directory, `../new-plugin-name`, or a custom path.

**Phase 4, end.** With the directories in place, Claude writes plugin.json, the plugin's manifest. The template contains `name`, `version` with the value "0.1.0", `description`, and an `author` object holding `name` and `email`. Three tasks close the phase: a README.md template, a .gitignore if needed (for `.claude/*.local.md`, for example), and git initialization when a new directory is being created.

**Phase 5.** Work on the skill starts from concrete usage examples and a plan for `scripts/`, `references/` and `examples/`. Claude creates `skills/<skill-name>/` and writes SKILL.md with a third-person description that contains specific trigger phrases, an imperative body of 1,500-2,000 words, and references to the supporting files. The skill-reviewer agent validates the result.

**Phase 6, start.** The plugin-validator agent examines the manifest written in Phase 4, along with the structure, naming, components and security. Claude fixes critical errors, plus any warnings that point to real problems.

**Phase 6, end.** Claude reports the validation results, what remains unresolved and its overall assessment of quality. It gives the number of critical issues and the number of warnings, and the user decides whether Claude fixes them now or proceeds to testing.